**`allow_files_over_limit` in `inference_hooks_config_updated`**

`allow_files_over_limit` is an optional boolean, which may be null, on the Claude Compliance API's `inference_hooks_config_updated` activity. It says whether, as configured after the change, a file over the size limit is accepted with no Inference hooks file validation. On a save of the settings, it is null or absent when the save left the setting out and the setting isn't available to the organization. On the record written when the organization's Inference hooks setting was turned on, which sets `enabled` to false, it is null or absent unless file validation was on.